A pattern of rising intelligence and agency, where agency means models' ability to do more things, becomes visible to those who track how fast AI models are changing and look past the snapshot of what they can do right now. This claim came from Rahul Sengottuvelu, Chief Technology Officer at Ramp, speaking with Claude Code creator Boris Cherny of Anthropic. In Sengottuvelu's account, Ramp had found it very helpful to pay attention to the scaling itself.